# Content blocks in an MCP connector response

The MCP connector is a beta feature of the Claude Messages API that reaches remote Model Context Protocol (MCP) servers without a separate MCP client. Its responses carry block types of their own.

A tool call appears as an `mcp_tool_use` block. Besides `type` and `id`, it has `name` for the tool, `server_name` for the MCP server, and `input`, an object of arguments:

```json
{
  "type": "mcp_tool_use",
  "id": "mcptoolu_014Q35RayjACSWkSj4X2yov1",
  "name": "echo",
  "server_name": "example-mcp",
  "input": { "param1": "value1", "param2": "value2" }
}
```

The tool's output arrives in an `mcp_tool_result` block. Its `tool_use_id` repeats the call's `id`, `is_error` is a boolean, and `content` is an array:

```json
{
  "type": "mcp_tool_result",
  "tool_use_id": "mcptoolu_014Q35RayjACSWkSj4X2yov1",
  "is_error": false,
  "content": [
    {
      "type": "text",
      "text": "Hello"
    }
  ]
}
```

That array holds `text` blocks. In requests that get images from MCP tools, it can hold `image` blocks too.

A third type, `mcp_tool_listing`, appears under the beta headers `mcp-client-2026-09-15` and `mcp-client-2026-11-21`. Whenever the API asks servers for their tools while producing a response, the response opens with one such block per server asked. Each has `type`, `mcp_server_name` and `tools`, and every entry in `tools` has a `name`, a `description` and an `input_schema`. Note the naming difference: the listing block identifies its server with `mcp_server_name`, while the tool use block uses `server_name`.

Since listings can occupy the first positions, `content[0]` is not a dependable place to look for anything. Select blocks by `type`. With the Python SDK, where `first` is the response from `client.beta.messages.create`:

```python
listing = next(block for block in first.content if block.type == "mcp_tool_listing")
```